Production deployments at scale, automated pipelines and agent systems, and applications that use skills programmatically share one recommendation from Anthropic. When "The Complete Guide to Building Skills for Claude" weighs where skills should be used in each situation, it assigns these three to the API and not to Claude.ai or Claude Code.